**What is `user_profile_id`, and why does it only matter for some leaves in the Access Transparency log?**

It is the ID of the user profile under which the accessed or preserved data was created. In the transparency log (beta, served through Claude's Compliance API), each leaf follows a leaf version, meaning a fixed field set identified by the entry's first byte. `user_profile_id` belongs only to version `0x02`, where it is the single optional field.

Everything else in `0x02` matches version `0x01`, which has no optional field. Both require the same 11 fields: `id`, `type`, `created_at`, `accessed_at`, `organization_id`, `organization_uuid`, `workspace_id`, `accessor_department`, `reason_code`, `actor`, and `resource_details`. A served value looks like this:

```json
"user_profile_id": "uprof_01H7Z9W1CEpdPaGUP2rbg1XD"
```